**My code treats every entry under `sources` in a Claude Tag workspace as a single object, and it breaks on `instructions`. Why is that one different?**

Instructions can be assembled from several levels at once. In the Claude API's beta Claude Tag workspace object, `sources` names the settings level that each value in `settings` comes from. Five members, `enabled`, `environment_id`, `guest_policy`, `model` and `reply_mode`, each hold one source object or null, so your code needs a null check for those.

`instructions` is an array instead. It lists every settings level that contributes text, broadest first, in the order their text is joined. When no level contributes any text, the array is empty. Iterate over `instructions` and read the other five as single values.